**The file pane in local sessions**

The file pane in Claude Desktop's Code tab is where you edit a file yourself. In a local session, it can edit files inside the session's working directory. Some files are view-only there, such as `.mcp.json` and `.claude/settings.json`, and you change one of those by opening it in another app. To open a file that Claude mentions, click its path in the chat.